A maintenance engineer at a bottling factory wants automated monitoring but dreads a setup that drags on for months. ARIA (Adaptive Runtime Intelligence), the Best Use of Claude Managed Agents winner at the Built with Opus 4.7 Claude Code hackathon, starts from much less. The engineer uploads a manufacturer's PDF and answers four plain-language calibration questions, and within 15 minutes the plant is profiled. After that, five agents watch live signals. If one of them detects a failure, or predicts that a failure is imminent, it produces a work order. That work order analyzes the component, the failure mode, the urgency, the parts and the intervention window. Idriss Benguezzou and Adam Hnaien built the system.